**Q: How do I block Claude from launching forks in Claude Code without switching off the whole mode?**

Use a deny rule. Add this entry to `permissions.deny` in your Claude Code settings:

```json
"Agent(fork)"
```

The rule stops Claude from starting forks, which are subagents that inherit the full conversation so far. It stops forks only and leaves fork mode on; fork mode is what lets Claude start a fork on its own.

Because the mode stays on, its other effect remains: in interactive terminal, VS Code, or desktop sessions on your machine, Claude can't wait for any subagent other than `web-fetch`. If you want the mode itself off, set `CLAUDE_CODE_FORK_SUBAGENT` to `0` instead.